An on-call runbook for a parking-garage operator's signage assistant needs a branch for this symptom: asking Anthropic to drop its record of an old Amazon S3 bucket returned a 400 on the first try. That response is normal for a `draining` bucket in customer-owned storage under Enterprise Frontier Safeguards (EFS, in beta on Claude Platform). The first Admin API call to delete the External Storage, Anthropic's record of the bucket, returns 400 with `external_storage_in_use`.

The next move is to get the External Storage and read `status.removal_started`:

- **`false`:** the error's message says what to do, so follow it.
- **`true`:** the removal can no longer be undone. Send the delete again every few minutes until it succeeds, which can take about 30 minutes. If an hour passes and it is still refused, contact the Anthropic account team.

Keep the bucket and Anthropic's access until the delete finishes.